**Revision endpoints in the Google Drive API v3**

`/files/{fileId}/revisions/{revisionId}` addresses one revision of a file. According to the google-drive-api skill in Anthropic's claude-tag-plugins repository, `GET` returns its metadata, and adding `?alt=media` downloads that revision's content, for binary files only. `DELETE` removes a non-head revision. `PATCH` accepts two bodies:

```json
{"keepForever": true}
{"published": true}
```

The first pins the revision, and the second publishes it, which applies to Workspace files.